**When my coordinator delegates to a subagent I see `agent.thread_message_sent`. Shouldn't asking the advisor look the same?**

No, a consultation is quieter on the outgoing side. In Claude Managed Agents (beta), when the primary thread consults its advisor (the model set in the `advisor` member of `multiagent`), the platform emits no `agent.thread_message_sent`, and no `agent.tool_use` either. A listener built on those two events will miss every consultation.

What you do see is a new thread. `session.thread_created` and `session.thread_status_running` appear with `agent_name` set to `anthropic.advisor`, and idle and terminated events for that thread come later. The advice itself shows up as `agent.thread_message_received` with `from_agent_name` set to `anthropic.advisor`. Count consultations from those events.